**I heard Zoom deprecated JWT. My understanding is that this hits our old Marketplace app but leaves our Video SDK signatures alone. Correct?**

Yes. The Zoom plugin's `build-zoom-rest-api-app` skill states that the deprecation covers only the Marketplace "JWT" app type used for REST API access. The JWT (JSON Web Token) signatures used in the Zoom Video SDK are not affected.

Apps of the deprecated type should migrate to Server-to-Server OAuth, in which a token is obtained from an account ID, a client ID and a client secret. The skill contrasts the two approaches in JavaScript:

```javascript
// OLD (JWT app type - DEPRECATED)
const token = jwt.sign({ iss: apiKey, exp: expiry }, apiSecret);

// NEW (Server-to-Server OAuth)
const token = await getServerToServerToken(accountId, clientId, clientSecret);
```